Temperature works in two directions for a language model. As the parameter controlling the randomness of predictions, it yields more creative and diverse text when raised, with multiple variations in phrasing and, in fiction, variation in the answers too. When lowered, it yields more conservative text that keeps to the most probable phrasing and answers. Lower values are more deterministic, but no value is fully so: with Claude, identical inputs might produce different outputs across API calls even at temperature 0.